A grain cooperative runs its delivery-ticket classifier on Amazon Bedrock and a sister tool on Google Cloud Vertex AI, both pinned to older Claude models with randomness deliberately held low. While upgrading to the `anthropic` Python SDK 1.x, the developer is unsure whether those models, or that setting, remain usable.

Check each platform separately, since Bedrock and Vertex AI set their own model retirement schedules. Older Claude models that a platform still serves accept `temperature`, `top_p` and `top_k`. Code that depends on the value and sends API version `2023-06-01` can pass it as `extra_body={"temperature": 0.2}`; version `2026-10-21` rejects all three on every model.

If the platform has retired the pinned model, choose a replacement first. That model decides whether the setting survives: Claude Opus 4.7 and later, for example, return a 400 for any request carrying it.